External tools can start a Claude Code session with a prompt already filled in by using a deep link, and Claude Code registers the `claude-cli://` protocol handler with the operating system for such links. Some environments restrict the registration of protocol handlers or manage it separately. In those environments, tell Claude Code to skip the registration by adding the `disableDeepLinkRegistration` key to a settings file with the value `"disable"`.